**Data dictionary: columns in a tag-based chargeback export**

This dictionary describes a two-column export built from a Usage and Cost Analytics API report grouped by `tags.claude_apps[cost_code]`, where `cost_code` is an example tag key. That grouping covers claude.ai projects plus chats, Claude Code sessions, and Cowork sessions outside projects that carry the tag. The report is in beta for eligible Claude Enterprise organizations.

**Column `cost_code`.** The tag value comes from the row's `group`, three levels down: `tags`, then `claude_apps`, then the tag key.

```json
{ "tags": { "claude_apps": { "cost_code": "CC-4410" } } }
```

**Column `amount_cents`.** The cost is expressed in cents, not dollars. The Python SDK exposes it as `row.cost.amount`.

Given `rows`, the report's result in the Python SDK, both columns are filled like this:

```python
for row in rows:
    tags = row.group.tags or {}
    cost_code = tags.get("claude_apps", {}).get("cost_code")
    amount_cents = row.cost.amount
```

**Rows to expect.** Each tag value with usage or cost gets one row, and one more row holds usage with no value. That extra row isn't proof that someone forgot a tag, because certain cost has no tag value even for a member who tags everything.

**Values that aren't cost codes.** An entry beginning with `anthropic:unknown` is not one of the tag's values, so it shouldn't be matched to a department.

**Stability over time.** Usage holds on to its value when someone later edits the tag or moves the chat or session into or out of a project. Some older usage is an exception after a move.